The Agent Proxy is the component that supplies the credential for Claude Tag's Salesforce connector. It injects the Salesforce credential at the network boundary, which lies outside the sandbox. The credential in question is Claude's own rather than a person's, and it comes from a Salesforce connected app (or External Client App) that uses the OAuth 2.0 client credentials flow.